Claiming that a Claude API application now meets its speed goal requires timing data able to support the claim. If the goal is stated at the 90th percentile, the measurements must include enough tasks for that percentile to be visible, or no result can be said to satisfy it. The chosen metric and percentile also stay as the user gave them. A goal phrased this way, such as a p90 below 10 seconds, is what `/claude-api latency-optimize` treats as a target.